A recipe app written in Go uses Claude with tools in three places. A nightly job needs only the final meal plan, an activity panel shows every message along the way, and a debugging command advances one step at a time. The team expects to write three separate loops.

The beta tool runner in the Claude API's Go SDK (`BetaToolRunner`), which handles the tool use loop automatically, can be driven in all three ways. `RunToCompletion()` is for simple one-shot usage and suits the nightly job:

```go
message, err := runner.RunToCompletion(context.Background())
```

The `All()` iterator processes each message in the conversation, which is what the activity panel needs. `NextMessage()` provides step-by-step iteration for the debugging command. In each case the runner is created with `client.Beta.Messages.NewToolRunner`, and only the method that drives it changes.